**Briefing: the Hex plugin for Claude**

Hex is one of the listings in the plugins section of the Claude marketplace, published at claude.com/marketplace/plugins/hex. Its tagline is "Answer questions with the Hex agent," and the listing carries an "Add to Claude" link.

**Purpose.** The plugin links Claude to a user's Hex workspace so that data insights arrive directly in Claude. In the listing's own words: "Connect to your Hex workspace to get data insights directly in Claude." The workspace that gets connected is the user's own.

**Capabilities.** Two activities are named for the Hex plugin. The first is finding Hex projects. The second is answering questions with the Hex agent, the activity that also supplies the tagline.

**Tools.** The plugin provides four tools, given in this order:

1. `search_projects`
2. `create_thread`
3. `get_thread`
4. `continue_thread`

One of the four names refers to projects, and the other three refer to threads. The three thread tools share the ending `_thread` and differ in their opening verb: create, get and continue. The remaining tool pairs the verb search with the plural noun projects.

**Summary of the parts.** The connection runs between Claude and a Hex workspace, the stated benefit is data insights inside Claude, the two named uses are project finding and question answering with the Hex agent, and the tool count is four.